Sofia's web app lives in one folder and its shared component library in another. In the Claude Code CLI she launches with `--add-dir` so Claude can work in both. After moving to the Code tab of the Claude Desktop app, she considers copying the library into the app's folder just to make it reachable.

Desktop has an equivalent of `--add-dir`, and its form depends on where the session runs. In a local session on her own machine, or in an SSH session on a remote machine, she adds folders to the session, so the library can stay where it is. A cloud session uses repositories instead of a project folder, so there she selects several repositories, in her case the app's repository and the library's repository.